**Where do I hook Claude Cowork up to my other tools?**

*I'm brand new to Cowork. People keep telling me to "connect Figma," but I can't find where that happens, and I'm not sure who decides what it can get at once it's connected.*

The feature you want is called connectors. A connector lets Claude Cowork work directly with one of your systems, such as Figma, GitHub or Google Drive. To set one up, open Cowork and go to Customize → Connectors. As for who decides, you do: permissions and access remain under your control. Cowork is more capable when it can work with your systems directly.